A theme park's operations head faces a crowded spring: seasonal workers are about to start, ride attendants need regular updates, new training has to be ready quickly, and management wants readable numbers. He asks whether one tool could help with all of it without leaving a chat with Claude.

The park uses Oneteam, an Employee Experience Platform with a connector in the Claude marketplace. Oneteam presents that connector as suited to four uses: onboarding new hires, keeping frontline teams informed, spinning up training, and turning platform data into clear reports, "all from the conversation." This is Oneteam's own description.

The connector's features line up with those uses. Claude can invite new members by email, publish or schedule organisation messages, create academy courses with content and quiz modules, and query engagement metrics and survey results. He would request each task in natural language, within one organisation he belongs to.